Noor runs a cleanup job that deletes old images from the registry as soon as a newer build is pushed. She is about to ship a new build of the proxy that sits in front of her company's Claude Code runners.

For the Claude Code self-hosted Agent Proxy on Kubernetes, she should hold that cleanup back. When updating the proxy, keep the previous digest and its image until a session works through the new pod, so that a rollback remains possible. The example Deployment pins the image by digest:

```yaml
image: <your-registry>/agent-proxy@sha256:<digest>
```

Noor writes down the old `sha256:` value before editing this line and leaves the matching image in the registry. She waits for the rollout to finish before checking, because until then an old pod can serve requests and a check can pass on it. Once a real session works through the new pod, the old image can go.